**`/init` and `CLAUDE.md` in Claude Code**

The `/init` command in Claude Code generates a `CLAUDE.md` file, which is the file used to teach Claude about your repository.

```
/init
```

Generating the file is the first step. After that, edit `CLAUDE.md` and add three kinds of information: your conventions, your test commands, and any directories that should not be modified. Running `/init` is also one of the steps that typically fix a hallucinated result, alongside @-mentioning the relevant files and providing the actual error output.